The support team at a meal-kit company notices that Claude's answers in their Slack channel are very terse, although nobody recalls setting anything there. A developer wants to see what is actually in force, including anything passed down from higher levels.

The Claude Tag API, in beta for Claude Enterprise organizations only, returns the settings that apply when a channel is read with `include_inherited` set to `true`. Those can come from the channel, its workspace, or the organization-wide Slack defaults. In Python, with an Enterprise Admin API key in `ANTHROPIC_API_KEY` and the channel's `slch_` ID:

```python
client = anthropic.Anthropic()

channel = client.beta.organization.claude_tag.slack_channels.retrieve(
    "slch_011CZkZmRt4vNq8sHbYw2KdX",
    include_inherited=True,
)

print(channel.settings.instructions)
```

Output such as `Be brief.` would show an instruction worth tracing. The parameter's spelling varies by SDK: `includeInherited` in Java and PHP, and `IncludeInherited` in C# and Go.